Mei is building a study assistant for her university lab. She wants one method that connects to a Model Context Protocol (MCP) server and a separate method that answers questions later, and she needs the link to the server to outlast the first method.

The Python "Build an MCP client" tutorial, written for the MCP Python SDK 2.4.0 or higher, solves this with `AsyncExitStack` from Python's `contextlib`. The class stores a stack, and `connect_to_server` enters the SDK's `Client` context through it. The stack keeps the server connection open after `connect_to_server` returns, until the class's `cleanup` method closes it.

```python
from contextlib import AsyncExitStack

# in MCPClient.__init__
self.exit_stack = AsyncExitStack()

# in MCPClient.connect_to_server
self.client = await self.exit_stack.enter_async_context(
    Client(server_params, mode="auto")
)
```

`server_params` is the `StdioServerParameters` object describing the command that starts Mei's server.